An `mcp_toolset` entry is the item in `tools` that references a remote MCP server in a request using the Claude API's MCP connector (beta). Its `mcp_server_name` has to match the `name` of a connection definition in `mcp_servers`. Each server listed in `mcp_servers` must be referenced by exactly one toolset, and leaving out the `mcp_toolset` entry is rejected as a validation error. In the Python parameters below, the string `example-mcp` appears in both places.

```python
mcp_servers=[{"type": "url", "url": "https://example/sse", "name": "example-mcp"}],
tools=[{"type": "mcp_toolset", "mcp_server_name": "example-mcp"}],
```